Four kinds of change are open to Claude when it does light bookkeeping in Orla: entering a transaction, entering a shared expense, setting a budget's limit, and fixing a transaction that already exists. The last of these is confined to three fields, namely the category, the payee and the note. This list of four is the write side of the Orla connector in the Claude marketplace.